**Q: Does Claude trim whitespace from tool arguments? I remember not having to think about newlines on Claude Opus 4.1.**

Don't rely on trimming with Claude Opus 5.6. String parameters in its tool calls keep their leading and trailing newlines, which is a change for code that moves from Claude Opus 4.1.

The risk falls on tools that match strings exactly. A value that ends in a newline isn't equal to the same value without one, so an exact comparison can fail even though the API request succeeded. Review each such tool when you migrate. Also read the call's `input` (`Input` in C# and Go) with a standard JSON parser, because Unicode characters and forward slashes might be escaped differently.